A user's practice, risk calibration and house conventions are written to a plain-text file that Anthropic's ai-governance-legal plugin (claude-for-legal repository) reads on every use, and any answer remains open to later change. The directory `~/.claude/plugins/config/claude-for-legal/ai-governance-legal/` holds what the plugin maintains: vendor AI reviews, impact assessments, a use-case registry, and a practice profile covering governance tiers, red lines and policy commitments. Users hear this in the orientation that the `cold-start-interview` skill gives after they choose quick or full setup.